Marisol maintains a small scheduling library with two volunteers, and their pull requests get one tired read-through before merging. Some weeks they catch a bad test but miss a stale comment; other weeks it is the reverse. She wants separate, focused checks for each kind of problem.

The PR Review Toolkit (`pr-review-toolkit`), a plugin in Anthropic's `claude-plugins-official` GitHub repository, is built that way. It bundles 6 specialized review agents, each focused on one aspect of code quality: code comments, test coverage, error handling, type design, code quality and code simplification. Marisol can use one agent individually for a targeted review, for instance when a contributor has only touched the tests. When a large change arrives, she can use the agents together for a comprehensive analysis of the pull request.